**The five steps of Summary Indexed Documents**

Summary Indexed Documents, a document-level Retrieval-Augmented Generation (RAG) method in the Claude Cookbook guide "Summarization with Claude" (August 7, 2024), runs in five steps:

1. Document summarization: generate a concise summary of each document in the corpus.
2. Context window optimization: ensure all summaries fit within the model's context window.
3. Relevancy scoring: ask a model to rank each summary's relevance to the query.
4. Reranking (optional): refine and compress the top-K results.
5. Answer the query.